**How do I confirm from Python which tier actually handled my call to Claude Opus 4.8?**

Read it from the response. The Messages API reports the assigned tier in the `service_tier` field of the `usage` object, with a value such as `"priority"`. With the Python SDK:

```python
client = anthropic.Anthropic()

message = client.messages.create(
    model="claude-opus-4-8",
    max_tokens=1024,
    messages=[{"role": "user", "content": "Name three uses for a paperclip."}],
    service_tier="auto",
)
print(message.usage.service_tier)
```

The name appears in two roles. The request parameter `service_tier` states which tiers are allowed, and `"auto"` means Priority Tier when available, with fallback to standard. The response field tells you what was assigned. Priority Tier requires an existing capacity commitment, and service tiers are legacy.